For a recipe app, Camille is designing a database table that stores every tool call the model makes. She asks which columns are always filled, which may be empty, and how wide the column for a tool's family should be.

The general block in the Claude beta Messages API is `BetaToolUseBlock`. It has `type: "tool_use"`, an `id` string, an `input` map and a `name` of at least 1 character:

```json
{
  "type": "tool_use",
  "id": "call_7",
  "name": "find_recipe",
  "input": {"dish": "soup"}
}
```

Two fields are optional. The `caller` field identifies the party that invoked the call. The `toolset_name` field, which may also be null, gives the toolset family for a toolset member tool_use, in 1 to 64 characters matching `^[a-zA-Z0-9_-]+$`. Camille makes both columns nullable and sizes `toolset_name` at 64 characters.